Page 1 of the initiation report produced in Task 5 of the initiating-coverage skill, in Anthropic's anthropics/financial-services repository, must follow an exact institutional format. It carries an "INITIATING COVERAGE" header, a rating box, analyst info, a chart, bullets and a table. The bullets need bold headers plus specific data. The skill's Report Assembly reference lists both skipping the Page 1 format and writing generic bullets as pitfalls to avoid.